Users of a small-business bookkeeping app each connect their own outside tools to an assistant. The developer needs one container of logins per person, with a readable label and a link back to the row in his own users table.

A vault in Claude Managed Agents is that container: it holds credentials for MCP tool servers, and one vault can represent one end user. In the Anthropic PHP SDK, `$client->beta->vaults->create` accepts a `displayName` for the label and a `metadata` array, where the app's own user ID fits.

```php
$vault = $client->beta->vaults->create(
    displayName: 'Alice',
    metadata: ['external_user_id' => 'usr_abc123'],
);
echo $vault->id . "\n"; // "vlt_01ABC..."
```

The returned vault's ID starts with `vlt_`. He stores it beside Alice's account and lists it in `vaultIDs` when creating her sessions.